**"Also check the second file" has to wait**

Consider a person who sends the follow-up "Also check the second file" while a run of Claude's code is still unfinished. An async tool loop on the Claude Messages API can't attach that sentence to its next request. It saves the sentence and delivers it once a response has no unfinished server tool call, MCP connector call, or run of Claude's code. Until then, each `user` message is limited to a single block type, `tool_result`.